Calling `client.beta.sessions.create(...)` in Python with a `github_repository` entry in `resources` starts a Claude Managed Agents (beta) session that mounts the repository and loads the skills in its root `.claude/skills` directory. The call also takes `agent` and `environment_id`; here `agent` and `environment` were created earlier. This is the same request used for any GitHub mount. `mount_path` is optional and defaults to `/workspace/<repo-name>`. Discovery runs in cloud sandboxes and needs the agent's `read` tool. Skills load without review, so mount only repositories you trust.

```python
session = client.beta.sessions.create(
    agent=agent.id,
    environment_id=environment.id,
    resources=[
        {
            "type": "github_repository",
            "url": "https://github.com/org/repo",
            "mount_path": "/workspace/repo",
            "authorization_token": "ghp_your_github_token",
        },
    ],
)
```